YAML frontmatter is the metadata block of `SKILL.md`, the main file of an Agent Skill for Claude. It must contain two fields, and each is subject to its own validation rules. `name` allows at most 64 characters, drawn from lowercase letters, numbers and hyphens, and excludes XML tags and reserved words. `description` can't be empty, can't exceed 1,024 characters and can't contain XML tags.

```yaml
---
name: bigquery-skill
description: Covers revenue metrics, pipeline data and usage analytics. Use when the user asks about these topics.
---
```